# SSH remote sessions in Claude Desktop on 3P: how the work is divided

An SSH remote session is a Code session split across two machines. The interface stays in Claude Desktop on the user's device. The Claude Code engine runs on a host that the user reaches over SSH, and there it edits files, runs commands and sends model requests to the inference endpoint. Code that lives on a development server, a build box or a cloud workstation can be worked on in place, with no copy on the device.

In Claude Desktop on third-party (3P), the feature needs version 1.40609.0 or later and starts switched off. Turning it on sends the organization's inference credential to the hosts that users connect to, unless the credential is a kind that stays on the device, so an administrator must allow hosts first.

**The credential on the host.** Where Claude Desktop passes a credential, Claude Code holds it for as long as its process runs on the host, even while Claude Desktop is closed. The same user account on the host, or a root user, can get it. A credential that expires, such as single sign-on or a credential helper that issues short-lived tokens, is therefore a better choice than a long-lived key. If users instead sign in on the host with AWS or Google, the engine uses credentials kept on the host, also while Claude Desktop is closed, and those same accounts can get them.

**The network on the host.** Model requests leave from the host, so it needs its own route to the endpoint and must trust the endpoint's certificate. Claude Desktop hands over the endpoint address only. The device's proxy settings, CA certificates and the shell's `AWS_*` and `GOOGLE_*` variables aren't passed, and a gateway at `localhost` on the device is refused.